**Porting Claude refusal retry code between Ruby, TypeScript and Python**

Moving refusal-retry code from one Claude SDK to another changes how the state object reaches the request. Ruby code builds `Anthropic::BetaFallbackState.new` and supplies `request_options: {fallback_state: state}`. TypeScript code sets the `fallbackState` request option to `new BetaFallbackState()`. Python code wraps the call in a block:

```python
state = BetaFallbackState()
with state:
    ...  # beta Create a Message call
```

The beta client-side refusal fallback middleware behind each form is `Anthropic::BetaRefusalFallbackMiddleware` for Ruby, `betaRefusalFallbackMiddleware()` for TypeScript and `BetaRefusalFallbackMiddleware` for Python.